Priya builds a reporting script for a furniture wholesaler and wants Claude to hand back a finished spreadsheet. She copied a request from a colleague into her usual Python call, `client.messages.create()`, and the part that lists the spreadsheet add-on has no place there.

What she is trying to use is Claude Skills: packages of instructions, code and resources that give Claude specialized abilities on the Claude API. The Claude Cookbook tutorial "Introduction to Claude Skills" (October 14, 2025) explains the mismatch. Skills are named in the `container` parameter, which only the beta API offers, so the Anthropic Python SDK call must be `client.beta.messages.create()`.

```python
response = client.beta.messages.create(
    model="claude-sonnet-4-6",
    max_tokens=4096,
    container={"skills": [{"type": "anthropic", "skill_id": "xlsx", "version": "latest"}]},
    tools=[{"type": "code_execution_20250825", "name": "code_execution"}],
    messages=[{"role": "user", "content": "Create an Excel file..."}],
    betas=["code-execution-2025-08-25", "files-api-2025-04-14", "skills-2025-10-02"],
)
```

The code execution tool in `tools` is mandatory as well.